**The worked example in ap-processor's Payment Run reference**

The Payment Run reference of the ap-processor skill, in Anthropic's Small Business plugin, includes a made-up example called Ray's Thursday run. The proposal lists 11 bills totaling USD 22,140. Two are past due: Johnstone USD 1,880 (18 days) and Ferguson USD 940 (7 days). A Watsco bill of USD 6,200 at 2/10, an early-pay discount, is worth USD 124 if paid by Friday. Three bills are held, two for quantity variances and one for an unreadable total. The balance after the run is USD 31,400, and a USD 18,900 payroll clears on the 15th. One approval question follows.